**Reading session status as a hint about open runs**

Seeing `idle` on a Claude Managed Agents (beta) session doesn't tell you that its dynamic workflow runs are closed. It can appear when every open run is idle, which happens at the budget (`budget_reached`) or after an interrupt. Seeing `running` doesn't tell you a thread is active either, since any running run holds the session there between bursts of thread work. During a running run, only one idle gets through: `session.status_idle` with `requires_action`, for the case where no thread is working and one is waiting on your client.